**Q: IT emailed to say Box is now set up for Claude Desktop. Does that mean I'm already connected, or is there something I need to click?**

You still have to connect your own Box account. In Claude Desktop on third-party inference, the admin adds the Box server for the organization, and then each user connects to it:

1. Open **Plugins** in Claude Desktop.
2. Find the Box entry under **From your organization** and click **Add** next to it.
3. Sign in to Box in the browser.

The entry may be named `Box`, or `Box-macOS` or `Box-Windows` if your organization has both kinds of devices. If both of those appear, choose the one for the operating system that you use.